**Annotated script: one task in, three events out**

The shell lines below drive a single turn of an existing Claude Managed Agents session over raw HTTP. Managed Agents is in beta, so the shared header array carries the beta header beside the API version.

```bash
HEADERS=(
  -H "Content-Type: application/json"
  -H "x-api-key: $ANTHROPIC_API_KEY"
  -H "anthropic-version: 2026-10-21"
  -H "anthropic-beta: managed-agents-2026-04-01"
)

# (a) listen
curl -N https://api.anthropic.com/v1/sessions/$SESSION_ID/events/stream "${HEADERS[@]}" &

# (b) assign work
curl -X POST https://api.anthropic.com/v1/sessions/$SESSION_ID/events "${HEADERS[@]}" \
  -d '{"events": [{"type": "user.message", "content": [{"type": "text", "text": "Review the auth module for security issues"}]}]}'
```

*Line (a)* opens the session's server-sent events (SSE) stream. The `/stream` suffix selects streaming; a GET on the path without it polls the session's events instead.

*Line (b)* hands the agent its task as a `user.message` event, wrapped in the request's `events` array.

For a simple turn, the stream prints this:

```
event: session.status_running
data: {"type":"session.status_running","id":"sevt_...","processed_at":"..."}

event: agent.message
data: {"type":"agent.message","id":"sevt_...","content":[{"type":"text","text":"I'll review..."}],"processed_at":"..."}

event: session.status_idle
data: {"type":"session.status_idle","id":"sevt_...","stop_reason":{"type":"end_turn"},"processed_at":"..."}
```

Every message consists of an `event:` line naming the type and a `data:` line holding JSON, and each event's `id` begins with `sevt_`. The first message announces that the session is running, the middle one holds what the agent said, and the last one closes the turn with a `stop_reason` of `end_turn`.

This script covers only that simple case. A session that reports `requires_action` has an unfinished agent and is waiting for the client to answer, which these two commands do not do.